**Short write failures and failures that predate a subscription**

A write failure that begins and ends between two of Anthropic's daily checks doesn't change a customer-owned storage bucket's `status.healthy`, the Admin API field holding the latest check result. With Claude API organization webhooks (beta), neither the failure event nor `external_storage.recovered` may arrive for it. A bucket that was already failing when you subscribed an endpoint to storage events is different: `status.healthy` reads `false`, yet the endpoint may never get `external_storage.failed`.